**Q: Where does the Claude Code Base Action get its Bedrock endpoint URL, and can I change it?**

The action constructs the Amazon Bedrock API endpoint URL automatically from the `AWS_REGION` environment variable. The README's example is `https://bedrock-runtime.us-west-2.amazonaws.com`, which has the region `us-west-2` in the hostname.

You can change it. Setting the `ANTHROPIC_BEDROCK_BASE_URL` environment variable overrides the constructed URL. Two variables are therefore involved when running Claude Code on Bedrock through `anthropics/claude-code-base-action@beta`: `AWS_REGION` supplies the region for the automatic URL, and `ANTHROPIC_BEDROCK_BASE_URL` replaces that URL with one you choose.